**Three PDF jobs the viewer skill does not take on**

Summarizing a PDF or pulling text out of it, applying a certified digital signature, and producing a new PDF are all excluded from one Claude skill. A request like "Summarize this PDF" is routed to the native Read tool. Signing stops at stamping an image on the page. Creation is excluded because the viewer handles only PDFs that already exist. The skill that draws these three boundaries is `view-pdf`, the interactive viewer skill of the PDF Viewer plugin in anthropics/knowledge-work-plugins on GitHub.